Pushing to Git is off for agents on a self-hosted Claude Managed Agents server until the operator lists permitted branches. Branch deletions and changes to non-branch refs, tags included, are refused in every configuration. Permitted branches are written under `refs/heads/`: a trailing `/` opens all branches beneath that entry, and an entry lacking it opens a single branch. The list belongs in `git.allowed_push_refs`, with the environment variable `CMA_GIT__ALLOWED_PUSH_REFS`.